**Scroll, keyboard, form and script keys in `configs`**

`browser_toolset_20260801`, the browser toolset offered in the Claude API beta Messages endpoint (POST `/v1/messages`), accepts per-member overrides for `scroll`, `scroll_to`, `wait`, `key`, `hold_key`, `type`, `form_input`, `file_upload` and `javascript_exec`. These names are keys of the optional `configs` object, and each is itself optional and nullable. The `type` key inside `configs` refers to the member called `type`. It is separate from the top-level `type` field, which holds the string `"browser_toolset_20260801"`.